**Q: My outcome evaluation came back `failed`. I take it the agent's work didn't meet my criteria?**

That reading is mistaken. In Claude Managed Agents on Amazon Bedrock (beta), a `result` of `failed` on a `span.outcome_evaluation_end` event means that the grader determined the rubric does not apply to the deliverables. Unmet criteria are reported as `needs_revision` or `max_iterations_reached`.

Two other verdicts are worth knowing alongside it. `satisfied` means that the criteria were met, and the session goes idle. `interrupted` means that the user sent an interrupt while evaluation was in progress. All three of `satisfied`, `failed` and `interrupted` are terminal, so no further evaluation cycles follow. The event's `explanation` field gives a human-readable account of the verdict.